Semiconductors and pharmaceuticals are patent-heavy fields where a company should file early or lose the race, whereas many open-source-heavy software segments are patent-light, and there it can sometimes make sense to forgo a patent altogether and put the money to other uses. That contrast is the competitive-landscape guidance given by the invention-intake skill, a first-pass screen for invention disclosures in the ip-legal plugin of Anthropic's claude-for-legal repository. The skill applies it within its strategic-value check.